A new buyer at a machine shop is asking three suppliers to price a bracket. She plans to send the drawing now and add the paperwork and inspection requirements later, when she issues the order. A colleague warns her that the prices she gets back won't hold.

The Claude for Manufacturing plugin, in the GitHub repository anthropics/claude-plugins-official, agrees with the colleague. Its supplier-quote-request skill has a reference file, `quality-clauses.md`, which defines quality clauses as the requirements a supplier must meet to be allowed to ship the part. The file says these clauses belong in the quote request rather than in the purchase order afterwards. They are part of the price, and "a supplier quoting without them is quoting a different job." For the buyer, that means the clauses go out with the request to all three suppliers.